**Drop count as a measurement when no eval exists**

The drop count, the number of `thinking` blocks dropped because earlier conversation content was edited, is a measurement in its own right. It lets a project without any eval proceed with a preserved-thinking migration on the Claude API, where every fix that removes an edit to the history is safe to propose. A minimal eval comes next for the three fixes that change behavior: a new compaction scheme, dropping thinking at a boundary, and changing what Claude is told or trusts.